Before loading Claude activity into a warehouse, a data engineer at a retail chain needs column names for a sessions table. He would rather model it on a real record than guess.

The Claude Compliance API's List local sessions endpoint, `GET /v1/compliance/apps/sessions/local`, has an example session object he can start from:

```json
{
  "type": "compliance_local_session",
  "id": "clls_eyJ2IjoxLCJvIjoiOWEx…",
  "organization_uuid": "9a1e0000-0000-0000-0000-000000000000",
  "workspace_id": "wrkspc_01SvYKoWVRVHoEbwESNvzYdR",
  "user": {
    "id": "user_01GpKpLmNoPqRsTuVwXyZaBc",
    "email_address": "engineer@example.com"
  },
  "product_surface": "cowork",
  "created_at": "2026-07-09T14:02:11Z",
  "updated_at": "2026-07-09T15:47:33Z"
}
```

Eight fields appear at the top level: `type`, `id`, `organization_uuid`, `workspace_id`, `user`, `product_surface`, `created_at` and `updated_at`. The `user` field is a nested object with `id` and `email_address`, so it flattens into two columns. His schema should allow nulls in `workspace_id`, `product_surface` and `user.email_address`. The full session object also defines `tags` and `truncated`, which this example omits.